**Q: I'm new to Zoom development. Which npm package do I need to embed a meeting in my web app with Component View, and what do I import from it?**

Zoom Meeting SDK Web Component View comes from the `@zoom/meetingsdk` package. Install it from NPM with this command:

```bash
npm install @zoom/meetingsdk --save
```

The import uses the `/embedded` path of that package and gives you the `ZoomMtgEmbedded` object:

```javascript
import ZoomMtgEmbedded from '@zoom/meetingsdk/embedded';
```

`ZoomMtgEmbedded` is what you call `createClient()` on to get the client instance that renders the meeting in a container element. These are the steps given by the Component View skill in the partner-built Zoom plugin in Anthropic's knowledge-work-plugins repository.